**Cloud sessions missing from Claude Code in VS Code**

To reach cloud sessions when Claude Code in VS Code says they are unavailable because of a variable, go to https://claude.ai/code and open them there. The variable responsible is `CLAUDE_CODE_DISABLE_NONESSENTIAL_TRAFFIC`, and the VS Code message names it directly: `Cloud sessions are unavailable while CLAUDE_CODE_DISABLE_NONESSENTIAL_TRAFFIC is set`. The restriction in VS Code applies while that variable is set.